Blackthorn Forge MCP, Blackthorn's MCP server for managing events in Salesforce, has four tools named individually under the Tools heading of its Claude marketplace listing:

```
salesforce_sobject_create
salesforce_sobject_get
salesforce_sobject_update
salesforce_soql_query
```

Three of the names begin with `salesforce_sobject_` and end in create, get or update. The fourth refers to SOQL, the Salesforce query language.